# Decision guide: where configuration goes and how a session names its agent

These choices apply to Claude Managed Agents under the `managed-agents-2026-04-01` beta. An agent is created with `POST /v1/agents`, and a session, started with `POST /v1/sessions`, refers to it in a field called `agent`.

**Do I need to create an agent at all?** Yes. A session can only be started against an agent that is already there, so agent creation is the required first step.

**Where do the model, system prompt and tools belong?** On the agent. `model`, `system` and `tools` are written as top-level fields in the body of `POST /v1/agents`.

**What if one session needs a different model, prompt or tool list?** Use the `agent_with_overrides` form of the session's `agent` field. It can replace `model`, `system` or `tools`, and the replacement holds for that one session only.

**How do I reference the agent without overriding anything?** Two forms are accepted. The short one is the ID as a string:

```json
"agent": "agent_abc123"
```

The longer one is an object, which has room for a version number:

```json
"agent": { "type": "agent", "id": "agent_abc123", "version": 1 }
```

| Need | Choice |
|---|---|
| Define `model`, `system`, `tools` | Top-level fields on `POST /v1/agents` |
| Refer to the agent by ID alone | String form of `agent` |
| State a version too | Object form with `type`, `id`, `version` |
| Change settings for a single session | `agent_with_overrides` form |